Send `203.0.113.5` to a Claude organization's IP allowlist through the beta Admin API and the list will hold `203.0.113.5/32`. Likewise, `2001:DB8:0:0::/48` is kept as `2001:db8::/48` and `203.0.113.5/24` as `203.0.113.0/24`. This normalization matters when you compare the list with your own copy. Listing one network twice brings 400 `ip_allowlist_duplicate_range`, with that network in `ip_range`. Turning the allowlist on or off doesn't alter the list's identifier, `ip_ranges_version`, because only the ranges determine it.